Judges and court staff need spoken proceedings turned into text in real time and in several languages, and they need material translated between those languages. One nonprofit that supplies both, using speech-to-text and translation models of its own, is Adalat AI. The India-based legal-tech organization builds technology for courts in India and across the Global South, and it counts CEO Utkarsh Saxena and CTO Arghya Bhattacharya among its co-founders.